**We bill in euros and write Go. Can I set a Managed Agents session budget in EUR, and are there several budget types to pick from?**

No on both counts. In Claude Managed Agents (beta), `USD` is the only currency that a session budget currently supports, and the budget's `type` is always `limit`. The other part of the object is `max_list_cost`, the ceiling on what the session consumes at public list rates. It holds an `amount` and a `currency`:

```json
{
  "type": "limit",
  "max_list_cost": {"amount": "500", "currency": "USD"}
}
```

That example is a $5 cap, since `amount` is a string of whole US cents. In Go and C# the field is spelled `MaxListCost`, while Java and PHP use `maxListCost`.